Request-response logs hold the prompts and completions of your traffic on Claude Models on Google Cloud (Google managed), the Claude offering that Google operates on Agent Platform. They come from Agent Platform's request-response logging service. Anthropic's recommendation is to keep no less than the most recent 30 days of them. Two uses justify that span: the logs help you understand your own activity, and they help you investigate possible misuse.